**Verity by Codacy: how the plugin checks an agent's code**

Verity by Codacy is a plugin listed in the Claude marketplace. The listing calls it "a pair programmer for coding agents." Its job, as the listing describes it, is to work next to the agent, catch logic errors, intent gaps and security flaws before the code reaches Git, and hand the fix back.

Some code is correct or incorrect depending on the order in which events happen, and the listing names payments and authentication as examples. For logic of that kind, the listing says Verity uses formal verification: it searches for the sequence of events that breaks the user's rule. A suspected problem is not enough to stop the work. Only a bug that Verity reproduces on the real code blocks.

The listing also says that results carry forward. What Verity catches goes into a knowledge base, and the next session builds on that knowledge base.

A user can also request a review directly. The plugin's analyze component runs an independent AI review of the current change on demand. That review is a second opinion on three things: the quality of the change, its security, and whether the code matches its stated intent.